"Our tokens name a host that nobody outside the building can resolve," says an engineer connecting a factory's maintenance-log MCP server to Claude Enterprise through an MCP tunnel. He is about to invent a public alias for it so that Claude can get there.

No alias is needed. In the **Tunnel OAuth configuration**, the connector setting that holds the OAuth URLs, the **Issuer** field accepts an internal value. Claude only validates against the issuer and never opens a connection to it, so whether it's reachable from outside makes no difference.

He enters the `https://` issuer identifier that appears in the authorization server's metadata and in its tokens, for example:

```text
https://sso.example.corp:8443
```

The token endpoint is a different case: Claude does call it, so it goes on a tunnel hostname or a qualifying public URL.